**Constructing `RedisSessionStore`**

`RedisSessionStore` is the reference Redis session-store adapter for the Claude Agent SDK for TypeScript, and it is built on the `ioredis` client. Its constructor takes a `client`, which is an `ioredis` connection, and a `prefix` for its keys. The instance is passed to `query()` as `options: { sessionStore: store }`. It is example code to copy into a project; npm does not carry it, and it is not maintained as production code.

```typescript
import Redis from 'ioredis'
import { RedisSessionStore } from './RedisSessionStore.js'

const store = new RedisSessionStore({
  client: new Redis({ host: 'localhost', port: 6379 }),
  prefix: 'transcripts',
})
```